**I've built webhook consumers for other platforms. For a Zoom Team Chat bot, I'd dispatch on the event type and action values, reply fast, and move slow jobs to the background. Does that match the recommended approach?**

It does. The partner-built Zoom plugin in Anthropic's knowledge-work-plugins GitHub repository includes a Team Chat webhook events reference for the Zoom Chatbot API, and its handler checklist ends with those same points: "Route by event type and action values" and "Respond quickly; do heavy work async if needed." Event types are names such as `bot_notification` and `interactive_message_actions`. The asynchronous part is conditional, applying when the handler has heavy work to do. The checklist's earlier items also apply: verify the request per Zoom's verification guidance and treat the payload as untrusted input.